**Q: Walk me through what happens on my server between the moment a Managed Agents worker picks up a job and Claude getting its answers.**

With self-hosted sandboxes in Claude Managed Agents (beta), the environment worker is the process you run to serve the queue of sessions. After claiming a work item, it first downloads the agent's skills and the session's memory stores. Those are copies for the session, and Anthropic stores the skills and memory stores themselves. Claude then runs on Anthropic's side and requests tool calls. Your worker executes each call locally and posts the result back. Because the model has to receive results to decide its next step, tool inputs and outputs leave your infrastructure and flow to Managed Agents at Anthropic.